**Is this end customer eligible for EFS, and what if they aren't listed?**

Confirming that an end customer qualifies for Enterprise Frontier Safeguards (EFS) on Amazon Bedrock happens on the platform's own systems. The company serving Claude fetches a file from Anthropic and searches it for the customer. Its Anthropic account team helps in two ways: the team has a script for the job, and it is the contact if the search finds no match. The file being searched is Anthropic's eligibility list.